**Getting cleanup notes from a mid-effort review**

Priya maintains a small billing service. She wants her automated review to flag leftover clutter and breaches of the rules her team wrote in CLAUDE.md, and she sometimes wants a longer list of findings than she normally gets.

Two Claude Code releases cover this. In 2.1.290, `/code-review` at medium effort was changed to also report cleanup findings and CLAUDE.md conventions findings on models without tuned review settings, a group that includes Opus 5.5 and Sonnet 5.5.

The number of findings is controlled by `--max-findings <n>|all`, added in 2.1.288, which reports more or fewer findings than the usual limit. Her choice is reused until she passes `--max-findings default`.

```
/code-review --max-findings all
/code-review --max-findings default
```

The first line asks for all findings, and the second ends the saved choice.